**Values copied from the CDK stack outputs**

The CDK stack outputs supply four of the values that a new deployment needs in its GitHub repository variables. A person following the new-fork checklist of the Long-Horizon Coding Agent demo, which Anthropic built for AWS re:Invent 2025 and later archived, looks to those outputs when filling in the screenshot and preview settings. The variables filled this way are:

- `SCREENSHOTS_BUCKET_NAME`
- `PREVIEWS_BUCKET_NAME`
- `PREVIEWS_CDN_DOMAIN`
- `PREVIEWS_DISTRIBUTION_ID`